**We have services in several languages and I'm porting the same middleware to each Anthropic SDK. How is the "pass it along" call spelled in each one?**

Every Anthropic SDK middleware forwards the request by invoking the next handler, meaning the following middleware or, at the end of the chain, the step that sends through the HTTP client. The spelling differs by language:

| SDK | Forwarding call |
|---|---|
| Python | `call_next(request)` |
| TypeScript | `next(request)` |
| C# | `next(request, cancellationToken)` |
| Go | `next(req)` |
| Java | `nextClient.execute(request, requestOptions)` |
| PHP | `$next($request)` |
| Ruby | `call_next.call(request)` |
| Rust | `next.run(request)` |

Note that C# and Java take a second argument: `cancellationToken` in C# and `requestOptions` in Java.